Reviewers who see only a finished document cannot tell what prompt produced it or what exchange shaped it. If they disagree with some of the guidance its author gave the AI, they have no way to get aligned on it. That is the weakness of one-on-one AI agents, even though a highly AI-fluent user could probably get great results from one, according to Asana Chief Product Officer Arnab Bose in a September 29, 2026 Anthropic article. The contrast drawn there is the shared task, where request, pushback and output sit together and the people reviewing can also change the instructions.